Nothing in the AWS account changes when an Enterprise Frontier Safeguards (EFS) storage deploy stops over a misnamed stack. The sign of this problem is a CloudFormation error that mentions `Fn::Select`: the stack is not called `anthropic-storage-<RoleDigest value>`, using the value passed as the `RoleDigest` parameter. Check both spots, correct them and rerun. The situation differs for an existing stack under some other name, which cannot accept the template at all. Its owner should leave it untouched and get in touch with Anthropic.